A `Blocked by auto mode` line in Claude Code, when no classifier problem is reported, means that auto mode's classifier judged the tool call unsafe. The fix depends on what you need:

* For a destination Claude needs throughout the task, such as a package registry, an internal domain, or a repository host, add it to `autoMode.environment`.
* For a command you want allowed from now on, add an `allow` rule.
* For a one-off action you did intend, state that intent in your next message and let Claude retry.